**Unreal Join/Start Pattern (Zoom plugin)**

The Unreal Join/Start Pattern is an example in the Meeting SDK skill of the partner-built Zoom plugin for Claude, kept in the anthropics/knowledge-work-plugins repository on GitHub. It sets out four steps for joining or starting a Zoom meeting from Unreal through the wrapper, the layer that exposes the SDK to Unreal code:

1. Initialize the wrapper SDK context.
2. Authenticate with a short-lived token or signature provided by a backend.
3. Trigger join/start through the wrapper API.
4. Bind wrapper event callbacks before user-interactive meeting controls.